The memory_distill `work_request.md` prompt in Anthropic's claude-cookbooks repository, an example for Claude Managed Agents, gives the agent instructions on how to carry out the distillation of transcripts into memory. The job is to be done as one workflow run, followed by a report of what happened. Transcripts are handled in groups of about 20, and each group must be finished before the next begins. The relevant lines are:

```
Run this as one workflow run and tell me what happened.

Work through the transcripts in groups of about 20, finishing each group before you start the next.
```